`shared.t1` through `tN` are keys in the `differentiation.json` file of the `k12-lesson-differentiation` skill, from Anthropic's anthropics/k12-teacher-skills repository. In the ELA (English language arts) mapping, they hold the core reading and writing tasks that all tiers share, with one task per key. Each task is faceted, meaning it has a part for each audience. The `teacher` facet gives the difficulty and what to watch for as a plain sentence, and the `student` facet is the task itself.

```
{teacher: "the difficulty and what to watch for, as a plain sentence", student: <the task>}
```